# Troubleshooting Claude Code: `AWS credentials expired or invalid`

**Symptom.** A request in Claude Code fails with a message like this one:

```text
AWS credentials expired or invalid · run /login and select "Claude Platform on AWS · refresh credentials", or run `aws sso login --profile myprofile` in another terminal · API Error: 401 ...
```

**Cause.** Your AWS session token has expired or was rejected. Claude Code shows this message when Claude Platform on AWS or the Mantle endpoint answers with a 401, the status those two providers use for an expired security token.

**Exception to check first.** When the hint says credentials are managed by this environment, none of the fixes below apply. Retry, or contact your administrator.

**Fix when `awsAuthRefresh` is set.** `awsAuthRefresh` is the credential refresh command configured for Claude Code, and the error message names it. Open another terminal, run that command (for example `aws sso login --profile myprofile`), finish the browser sign-in, and retry the request.

In an interactive session you can run the same command from inside Claude Code, with no restart:

1. Run `/login`.
2. Choose **3rd-party platform**.
3. Under **Using 3rd-party platforms**, select **Claude Platform on AWS · refresh credentials**.

**Fix when `awsAuthRefresh` isn't set.** Renew the AWS credential yourself, whichever kind you use: your SSO sign-in, access keys, API key, or proxy token.

**If the error comes back.** When the refresh command succeeds and the message still repeats, test the identity outside Claude Code. Use the same shell and the same profile:

```bash
aws sts get-caller-identity
```